**Rendering the sandbox chart before installing it**

To see the rendered output of the Kubernetes sandbox recipe in anthropics/anthropic-cli without installing anything, run `helm template` against the chart's OCI address with your values file:

```sh
helm template cma oci://us-docker.pkg.dev/anthropic-public-registry/sandboxes/charts/cma-sandboxes --version <version> --namespace cma -f my-values.yaml
```

Replace `<version>` with the chart version you want. When you are ready to install, `helm install` accepts the identical arguments. The chart at that address is `cma-sandboxes`.